Claude API rate limits use the minute as their unit of time. They are expressed in two quantities: requests per minute, abbreviated RPM, and tokens per minute, abbreviated TPM. Each usage tier has maximums of both kinds. The method used for rate limiting is a token bucket algorithm. The per-minute basis separates rate limits from spend limits, the other limit type on a tier, which are measured per month.